# Incident review: a nightly Java job that lost its long Claude responses

**What happened.** A nightly job built on the Anthropic Java SDK generated long product descriptions through the Claude API. After its `maxTokens` value (the cap on output length) was raised sharply, some non-streaming calls ended without any response from Anthropic.

**First attempt.** An engineer gave that one call a longer limit by adding a `RequestOptions` argument, where `client` is the `AnthropicClient` and `params` the `MessageCreateParams`:

```java
import com.anthropic.core.RequestOptions;
import com.anthropic.models.messages.Message;
import java.time.Duration;

Message message = client.messages().create(params,
    RequestOptions.builder().timeout(Duration.ofMinutes(15)).build());
```

This is the correct way to set a timeout for a single call, but the failures continued.

**Cause.** The job's network dropped connections that stayed idle for a while. A large `maxTokens` value without streaming is exposed to exactly this risk: the request can fail or time out before an answer comes back. The SDK sends periodic pings to the API to hold the connection open, and these reduce the effect of such networks without being a guarantee against it.

**Resolution.** The team switched the call to streaming, the recommended option for longer-running requests, and recorded two facts for the next maintainer:

- A started stream fails after 5 minutes with no data. Passing `Timeout.builder().read(Duration.ofMinutes(15)).build()` as the streaming request's `timeout` raises that limit, and `Duration.ZERO` lifts it.
- A whole-request `timeout`, like the plain `Duration` in the first attempt, would still end a stream that outlasts it.